**After updating a Claude Tag Bundle Domain, what comes back? I want to log the result.**

The Claude API's beta Update Bundle Domain endpoint returns a `BetaClaudeTagBundleDomain` object, which represents the Bundle's network rule. An example 200 response looks like this:

```json
{
  "id": "apr_01SvpyRQK3nN6eH9uhRA7n1q",
  "action": {
    "type": "allow"
  },
  "bundle_id": "capp_011CZkZjLP1cWxj5EtMmdgbq",
  "created_at": "2026-12-01T17:00:00Z",
  "match": {
    "condition": null,
    "hosts": ["example.com"],
    "methods": ["GET", "HEAD", "OPTIONS"],
    "path_patterns": ["^/docs(/|$)"],
    "ports": [443]
  },
  "read_only": false,
  "type": "bundle_domain",
  "updated_at": "2026-12-01T17:00:00Z"
}
```

At the top level it has `id`, `action`, `bundle_id`, `created_at`, `match`, `read_only`, `type`, and `updated_at`. Nested in `match` are `condition`, `hosts`, `methods`, `path_patterns`, and `ports`. The `type` value is `"bundle_domain"`.